**Firefox and the Zoom Video SDK for web**

Firefox appears with two issues in the browser-specific table of the Zoom plugin's Video SDK web troubleshooting guide. The first concerns virtual background, which requires Firefox 90+; the solution is to update the browser. The second is a set of WebRTC issues, WebRTC being the browser technology for real-time audio and video. For those, the guide recommends using Chrome if the use is critical.